Is the file's ID already known? The answer picks the method when TypeScript code needs a name and byte size from the Claude Files API. With an ID in hand, ask for that file alone through `client.files.retrieveMetadata(fileId)`. When the goal is to browse what is stored, loop over `client.files.list()` with `for await`. The fields `filename` and `size_bytes` are present on both results.

```typescript
const meta = await client.files.retrieveMetadata("file_011CNha8iCJcU1wXNR6q4V8w");
console.log(`${meta.filename}: ${meta.size_bytes} bytes`);
```

This applies to `@anthropic-ai/sdk` 0.119.0 or later, and not to Amazon Bedrock or Google Vertex AI, where the Files API is unavailable.